Greenhouse sensors feed a Go agent that reads humidity and adjusts vents all day through the Anthropic SDK tool runner. To keep its history small, the developer stops the runner, summarizes by hand and starts a new one.

The runner can do this itself with on-demand compaction, a beta feature that swaps a conversation for a summary block. Create the runner with the `compact-2026-09-04` beta, because the runner doesn't add it. When the code decides it is time, call `CompactBeforeNextTurn()` on the runner. Once the current turn and its tool calls have completed, the runner sends the compaction request and replaces its history with the returned message.

The method name varies by SDK language:

- Go and C#: `CompactBeforeNextTurn()`
- Python: `compact_before_next_turn()`
- Ruby: `compact_before_next_turn`
- TypeScript, Java and PHP: `compactBeforeNextTurn()`